Experimental features and new model capabilities on Claude Platform can be used ahead of their arrival in the standard API. Memory stores for Claude Managed Agents, which persist agent memory between sessions, are one such beta feature. A memory store request carries `agent-memory-2026-07-22` on the Claude API, Claude Platform on AWS, and Claude Models on Google Cloud (Anthropic managed), or `managed-agents-2026-04-01` on Amazon Bedrock. Values like these, which open early access, are called beta headers.